A developer on a district's technology team is adapting a set of lesson tools and wonders how word-and-definition pairs should reach the printed math sheet. His first instinct is to lay them out as a table with vertical bars inside a text field.

Anthropic's `k12-lesson-differentiation` skill rules that out. In its math reference, each worksheet's Vocabulary section comes from a `from_shared: vocabulary` block, which pulls the terms from the `shared` data used by all three tiers:

```markdown
## Vocabulary
[`from_shared: vocabulary` — the renderer formats the term–meaning pairs itself; never type a pipe-character table into a `text` field]
```

Because the renderer formats the term–meaning pairs itself, the skill tells Claude never to type a pipe-character table into a `text` field. Drawing the glossary from `shared` also keeps it identical on the Group A, B and C worksheets.